Every morning, the dispatchers at a courier company open Claude Desktop on third-party (3P), start a new task, pick the same working folder, and click through a prompt asking whether they trust it. Several have complained about the repetition. Their administrator can remove those steps in `allowedWorkspaceFolders`, the managed configuration setting that lists the folders users may attach, by writing the entry as an object and setting `isDefaultSelected` to `true`:

```json
[{"path": "~/Documents/Claude", "isDefaultSelected": true}]
```

The folder now appears already selected on the new-task page, and the trust prompt is skipped. The selection is a default and not a lock: a dispatcher who doesn't want the folder attached to a particular task can remove it.